`anthropic_beta_claude_tag_slack_workspace`, the resource for a connected Slack workspace in the Anthropic Terraform provider (public beta), supports import through the `terraform import` command. The command takes the resource address followed by the identifier, written in this example as the placeholder `'<id>'`:

```shell
terraform import anthropic_beta_claude_tag_slack_workspace.example_beta_claude_tag_slack_workspace '<id>'
```